**One response handler for three tool versions?**

*Some of our services send `code_execution_20250825`, others `code_execution_20260120`. If one moves to the latest, does our shared response handler have to fork?*

It can stay as one. The three current versions of Claude's code execution tool, `code_execution_20250825`, `code_execution_20260120` and the latest, `code_execution_20260521`, all return the same documented response blocks. Moving among them means editing the `type` string, as in this Python tool list:

```python
tools=[{"type": "code_execution_20260521", "name": "code_execution"}]
```

Every supported model accepts all three, though on Claude Haiku 4.5 the newer two behave like `code_execution_20250825`. The legacy `code_execution_20250522` is a different case, because its result type differs.